While an auction is live, a Go service asks Claude to describe a new lot about once a minute, always behind the same long house style sheet. The developer wants that sheet reused across the burst and has no reason to keep it around afterwards.

Prompt caching with its default lifetime suits this rhythm. In the Claude Go SDK, `anthropic.NewCacheControlEphemeralParam()` builds a cache marker whose TTL (time to live) is the default 5 minutes. It takes no arguments and is assigned to `CacheControl` on the system text block:

```go
System: []anthropic.TextBlockParam{{
    Text:         longSystemPrompt,
    CacheControl: anthropic.NewCacheControlEphemeralParam(),
}},
```

On the last system block, the marker caches any tools along with the system prompt. For slower sales, a 1-hour TTL is available through `anthropic.CacheControlEphemeralParam{TTL: anthropic.CacheControlEphemeralTTLTTL1h}`.